# Incident review: files kept changing after the pause

**System:** self-hosted Claude Managed Agents. **Agent:** a log-cleanup agent that had begun deleting the wrong directories.

**What happened.** The on-call engineer paused the agent, saw its tool calls marked as interrupted in the session history, and closed the alert. Changes kept appearing afterward.

**Finding 1: "interrupted" was read as "had no effect."** While an agent's status is `pausing`, any worker can still start a queued command or file write, including one that the history lists as interrupted. MCP and custom tool calls that were already sent can finish too.

**Finding 2: a background process survived.** The release's sandbox images usually end running commands at once, or within about 30 seconds if the worker still responds, but other workers can finish them. Background processes run until the session's container or pod ends, and they can outlive the worker when it runs outside a container or pod.

**Finding 3: our application stayed up.** An application can start a custom tool call even at `paused`.

**Finding 4: a coordinator was missed.** Another agent used the cleanup agent as a subagent. That coordinator's session wasn't paused, so its sandbox could keep its access and the subagent's calls could start or finish. Listing the paused agent's sessions doesn't show such sessions.

**Actions**

1. Stop the sandbox after a pause, then check whether the last commands and file writes took effect.
2. Stop the application, and compare MCP and custom tool activity against each tool's own records.
3. Use those records for MCP tool listings, which can retry, and for web searches and fetches, which can run without appearing in the history.
4. Pause every coordinator whose sessions have the agent in `agent.multiagent` (`Agent.Multiagent` in C# and Go).